**Why isn't a token just a token when it comes to Priority Tier capacity? Looking for the rule behind the multipliers.**

The burndown rates, meaning how much committed capacity each token consumes on the Claude API, reflect the relative pricing of each token type. The baseline is 1 to 1 for both input and output. Cache reads and cache writes have their own rates, and so does US-only inference: on Claude 4.6 and later models, a request with `inference_geo: "us"` is priced at 1.1x, so each input or output token draws down 1.1 tokens. On Claude Sonnet 4.6, for instance, 2,000 US-only output tokens use 2,200 tokens of capacity. Priority Tier is limited to existing commitments, and service tiers are legacy.